A craft brewery's reporting agent already gives up on slow shell commands after 30 seconds, but it only stops waiting. The stuck fermentation-report script keeps running, and the following commands hang behind it.

For the Claude API's bash tool (`bash_20250124`), where the application owns the long-lived bash session, a passed deadline calls for three actions. First, stop the shell along with everything the command started. Second, restart the session so that later commands have a working shell. Third, tell Claude what happened by returning a `tool_result` block whose `is_error` is `true`, which marks the call as failed:

```json
{
  "role": "user",
  "content": [
    {
      "type": "tool_result",
      "tool_use_id": "toolu_01A09q90qw90lq917835lq9",
      "content": "Error: command did not finish within 30 seconds",
      "is_error": true
    }
  ]
}
```

The brewery's agent had skipped the first two actions, which is why the hung script went on blocking the session.